Claude for Excel, Claude for PowerPoint, Claude for Word, and Claude for Outlook are available to people on both Mac and Windows. Anthropic opens all four add-ins to users on any paid Claude plan. That includes Claude for Outlook, which was announced as a public beta when the Excel, PowerPoint, and Word add-ins became generally available.